To learn the rules of Anthropic's bug bounty, a researcher working on the @claude service plugins can go to hackerone.com/anthropic, the company's program page on HackerOne. According to SECURITY.md in the Anthropic-maintained repository anthropics/claude-tag-plugins, that page is where the Bug Bounty Program Guidelines are defined.